**How to check a Zoom classic scope list for gaps**

Names such as "write" and "admin" do not reliably show which APIs a Zoom classic OAuth scope (a named permission requested by an app) includes. The Zoom plugin in anthropics/knowledge-work-plugins gives every scope's associated APIs in `partner-built/zoom-plugin/skills/oauth/references/classic-scopes.md`, and these steps use those lists.

1. **Match the user-management calls.** `user:write` ("View and manage your user information") lists Create users, Update a user, Delete a user, Update user status and Update user settings. It also has the calls that update a user's email, password and presence status, plus Bulk update features for users and Revoke a user's SSO token.

2. **Do not expect extra calls from the admin variant.** `user:write:admin` ("View users information and manage users") repeats the same 31 APIs.

3. **See which reads the write scopes already hold.** Get a user, List users, Get user settings, Get user permissions, Get user summary and Get a user's token are present in both.

4. **Look for the three absent reads.** Neither write scope lists Get a user presence status, Get meeting summary templates or Get Meeting Template detail. They are found under `user:read` and `user:read:admin`. Presence is therefore updated through a write scope and read through a read scope.

5. **Treat Visitor Management separately.** Its admin and non-admin write scopes do differ, although both say "Update visitor management information". `visitor_management:write` has Update an invitation, Delete an Invitation and Check in a visitor, whereas Send an invitation appears only under `visitor_management:write:admin`.

6. **Add visitor reads if needed.** Get a list of visitors by location and Invitation details by invitationID come from `visitor_management:read` ("View visitor management information").